**Telling self-hosted runners where the Agent Proxy is**

Sending Claude Code sessions through the self-hosted Agent Proxy (public beta) takes two steps in a fixed order. First allow the hosts that the sessions need. After that, give each self-hosted runner and each orchestrator the address `https://<proxy-host>:8443`. An orchestrator's `spawn-runner` hook is responsible for putting the address on every runner it launches, and the address arrives in the hook through an environment variable. That variable is `SELF_HOSTED_RUNNER_AGENT_PROXY_URL`, and it works as an alternative to the command-line flag `--agent-proxy-url`.